The riv2025-long-horizon-coding-agent-demo is Anthropic's archived agent system that builds full-stack applications from GitHub issues using AWS Bedrock AgentCore and the Claude Agent SDK. Its LEARNINGS.md file gives a workaround for container logs that may not reach CloudWatch: read the GitHub issue comments. The container posts those comments through direct API calls, and LEARNINGS.md calls them the most reliable observability channel until log delivery is fixed.